**I've just finished my first skill for a Claude Code plugin and I'm not sure it's ready. Is there some list I can go through before calling it done?**

There is one in Anthropic's plugin-dev toolkit. Its skill-development skill provides a validation checklist to run before finalizing a skill, grouped into five areas:

1. **Structure**: SKILL.md, its YAML frontmatter and the files it references.
2. **Description quality**: third person, trigger phrases and concrete scenarios.
3. **Content quality**: imperative writing, a lean body, and working examples and scripts.
4. **Progressive disclosure**: core concepts in SKILL.md, with details, examples and utilities in separate folders that SKILL.md points to.
5. **Testing**: the skill triggers on expected queries and its references load when needed.